You added a billing API key to a Claude Tag Bundle through the Claude Tag API (a beta restricted to Claude Enterprise organizations), and now you want Claude to use it in both the support channel and the finance channel in Slack. Storing the credential was only part of the setup. Every Slack channel or workspace where Claude should use the Bundle's credentials needs the Bundle connected to it, and that connection is called attaching the Bundle.